**Q: Never done one of these Agent SDK workshop breakouts. Which first?**

Start with `00-warmup/`. In Anthropic's Agent SDK workshop (the `anthropics/agent-sdk-workshop` repository), it is the breakout marked as the starting point for anyone new to breakouts, the exercises where you assemble an agent from pre-built tools and sub-agents.

The warmup uses the same briefing task as the guided demo in `01-guided-demo`. Keeping the task the same lets you feel the transition from the demo, where you flip a switch and watch, to a breakout, where you pick the components and write the system prompt yourself in `config.py`. After that you can move on to a use case that matches your work, such as `customer-support/` or `sre-agent/`.